**Rate limits for `$.ui.invalidate` and `ui.pointer`**

`$.ui.invalidate('ui.render')` triggers redraws in a Claude Code mod, and those redraws are throttled to 10 a second. In the terminal, the rate is 30 a second for the visible pane, the expanded band, and the hint line under the prompt. Calls that come sooner are coalesced.

```js
$.ui.invalidate('ui.render')
```

`ui.pointer` clicks have their own limit of two a second, and the app drops the rest.